**Q: Will long prompts in Claude API spans blow past my collector's 1 MB request cap?**

The default is chosen to avoid that. With Full content, the OpenTelemetry mode that includes model prompts and responses, each span holds up to 0.75 MB of content by default. That amount stays below the 1 MB request limit of many observability platforms and proxies, and it fits a 200k-token context window of English text.

If you select a partner platform as the **Provider** for a destination, the Claude Console sets a limit that the platform accepts. Content over the limit gets shortened, and the span is marked with `anthropic.content.truncated` set to `true`.